A product manager, Ingrid, is writing a short internal guide for her team about what to do when Claude does not respond. Her draft lumps every failure under "Claude is broken." A teammate points out that sometimes waiting a few minutes fixes things and sometimes it does not, and asks her to separate the cases.

Claude distinguishes two situations. A service incident is a disruption where Claude is unavailable or significantly degraded for all or most users, and it represents an actual technical problem with Anthropic's systems. A capacity constraint is different: the system is functioning normally while managing high demand, it is temporary, and it is not an outage. Ingrid rewrites her guide with two entries. For a capacity message, the team tries again in a few minutes. For a suspected service incident, they check status.claude.com.